**Q: So on a trading desk, Anthropic's guide gives Claude the pricing and hedging?**

It does not. Anthropic's guide "The AI investment firm" leaves both pricing and hedging with the team, along with the decision about when to step in. Trading and execution is one of the guide's four front-office seats, and the work that it assigns to Claude there is pre-market prep, parsing dealer runs and fill forensics. Those three tasks sit on the routine side of the guide's operating model, while pricing, hedging and the timing of an intervention are on the side that it reserves for human input.